**Decision guide: does a Zoom app need Camera Mode or Immersive Mode?**

The Layers API of the Zoom Apps SDK offers two rendering views. These questions, based on the Layers API reference in the Zoom plugin's `zoom-apps-sdk` skill, help pick one.

**Must the app place other people's video?** Then it needs Immersive Mode, where `drawParticipant` accepts any participant. In Camera Mode it can draw only the user themselves.

**What should change on screen?** Immersive Mode covers the entire meeting view and is seen by all participants. Camera Mode alters just the user's own camera, and everyone sees the result on that user's feed.

**Does the design rely on images or a webview?** That does not settle the choice, since `drawImage` and `drawWebView` work in both modes.

**Which Zoom client versions are involved?** According to the reference's version history, `drawWebView()` and `clearWebView()` arrived in client 5.10.6 with SDK 0.16.11+. Camera Mode came in client 5.13.1 and `cameraModeMirroring` in client 5.13.5, both with SDK 0.16.

**If Camera Mode is the answer, how will startup be handled?** It has a race condition: it uses CEF (Chromium Embedded Framework), which takes time to initialize, and a draw call made too early may fail. The approach that the reference rates best is drawing inside an `onRenderedAppOpened` listener. Its alternative is to check the running context:

```javascript
const { runningContext } = await zoomSdk.getRunningContext();
if (runningContext === 'inCamera') {
  // CEF is ready, safe to draw
}
```